**Q: Our Claude Opus 5.5 product handles support chats and long coding sessions. After the three-arm preserved-thinking test, is one blended score table okay?**

Split it by traffic class, so support chats and coding sessions each get their own figures. For every class, put these side by side:

- three eval scores: current harness (Arm 1), current harness with `drop_block` (Arm 2), fixed harness with `drop_block` (Arm 3)
- token usage
- two drop counts, one from Arm 2 and one from Arm 3

`drop_block` is the Claude API setting that drops thinking blocks invalidated by edits to earlier turns rather than failing the request. Arm 1 contributes no drop count because it is the eval's existing score, with no new run.